Auto mode, one of Claude Code's permission modes, can't be granted through a `https://claude.ai/code/new` link. The Claude app for iOS and Android doesn't let a link give anyone access to it. As a result, when the link's `model` parameter names a model that supports Auto mode and the person's default model doesn't support it, the app ignores `model` and keeps their default model for the new session. The `mode` parameter accepts `plan` or `code`, and neither value selects Auto mode.